Priya, a backend developer at a logistics firm, installs Claude Code on a work laptop. The office network routes traffic through a proxy that opens encrypted connections, inspects them and re-signs them with its own certificate, and she wants to know where that certificate has to go so Claude Code accepts it.

This kind of device is a TLS-inspection proxy, and its root certificate belongs in the operating system's trust store. Out of the box, Claude Code trusts two sets of Certificate Authority (CA) certificates together: the Mozilla CA certificates bundled with Claude Code, and the certificates in the OS certificate store. Because the OS store is already one of the default sources, Priya, or her IT team, installs the proxy's root certificate there, and Claude Code with its default settings trusts it.